Rafael's Rust worker has picked up a job from an environment on Anthropic's API. He now needs three signals for that job: an acknowledgement, a heartbeat and a stop. He planned one wrapper with a single return type for all three.

In the Anthropic Rust SDK, the beta resource `client.beta().environments().work()` has a method for each action on a self-hosted work item. `ack(WorkAckParams)` sends `POST /v1/environments/{environment_id}/work/{work_id}/ack`, and `stop(WorkStopParams)` sends `POST /v1/environments/{environment_id}/work/{work_id}/stop`. Both return the work item type, `BetaSelfHostedWork`, when awaited. The third is the exception: `heartbeat(WorkHeartbeatParams)` sends `POST /v1/environments/{environment_id}/work/{work_id}/heartbeat` and returns `BetaSelfHostedWorkHeartbeatResponse`. Rafael can share result handling between `ack` and `stop`, but `heartbeat` needs its own.